A platform lead at a logistics firm reaches Claude through Claude Platform on AWS rather than Amazon Bedrock. His engineers use Claude Desktop and connect to Linux servers over SSH. He has seen the Amazon Bedrock steps for letting the Claude Code engine sign in with an AWS profile stored on the server, and he wonders whether his team can follow them.

They can, in Claude Desktop 20.12914.0 or later. The same setup steps apply to an AWS profile on Claude Platform on AWS. The difference is in permissions: the profile gets that provider's permissions in place of those for Amazon Bedrock.

One case takes a different route. With in-app AWS sign-in (IAM Identity Center), on either Amazon Bedrock or Claude Platform on AWS, users sign in on the host instead.